**Q: Can I interrupt a Bedrock Managed Agents thread while it's waiting on an MCP consent prompt, then send the user's answer afterwards so the tool carries on?**

That won't work. In the beta Managed Agents API on Amazon Bedrock, a tool call waits after an `agent.mcp_elicitation` event, which is an MCP server's request for a person to act, such as signing in or giving consent. Once a `user.interrupt` reaches the waiting thread, the tool call ends with an error result. The service applies no answer after that point, so a later `user.mcp_elicitation_response` has no effect on the call.

If you want the call to go on, send the person's answer and hold off on the interrupt.